**One expression, taken apart: getting text out of a C# batch result**

In the Anthropic C# SDK, a successful result from the Message Batches API (requests submitted as a group and read back later) contains a message made of content blocks. This expression extracts the text blocks:

```csharp
ok.Message.Content.Select(b => b.Value).OfType<TextBlock>()
```

Read it from left to right.

1. `ok` is an `out` variable. It comes from the condition `item.Result.TryPickSucceeded(out var ok)`, where `item` is one entry streamed for the batch.
2. `ok.Message` is the response to that request.
3. `Content` is the message's collection of content blocks.
4. `Select(b => b.Value)` reaches into every block for its `Value`.
5. `OfType<TextBlock>()` passes along the values that are `TextBlock` instances and drops the rest. The string itself is in each one's `Text` property.

`Select` and `OfType` are LINQ methods, which accounts for `System.Linq` among the imports:

```csharp
using System;
using System.Linq;
using System.Threading.Tasks;
using Anthropic;
using Anthropic.Models.Messages;
using Anthropic.Models.Messages.Batches;

AnthropicClient client = new();
```

The last three imports belong to the SDK, and `Anthropic.Models.Messages.Batches` is the one specific to batches. Here is the expression in place, for a `batch` whose `ProcessingStatus` has reached `"ended"`:

```csharp
await foreach (var item in client.Messages.Batches.ResultsStreaming(batch.ID))
{
    if (item.Result.TryPickSucceeded(out var ok))
    {
        foreach (var block in ok.Message.Content.Select(b => b.Value).OfType<TextBlock>())
        {
            Console.WriteLine($"{item.CustomID}: {block.Text}");
        }
    }
    else if (item.Result.TryPickErrored(out var failed))
    {
        Console.WriteLine($"{item.CustomID}: {failed.Error.Error.Type.Raw()}");
    }
}
```

A failed request follows the same `if`-with-`out` pattern along a different path: `TryPickErrored` fills `failed`, and `failed.Error.Error.Type.Raw()` returns the type of error.